The sprint planning view in the Canopy build plan (`prompts/canopy/BUILD_PLAN.md` in Anthropic's archived repository anthropics/riv2025-long-horizon-coding-agent-demo) is where work moves from the backlog into a sprint of the JIRA-like Canopy app. It specifies capacity planning in story points, auto-assignment based on component ownership, and backlog filtering by epic, label and similar fields. Issues can be dragged from backlog to sprint or added in bulk. A commitment display shows story points committed versus capacity along with the sprint's issue count and warns when over capacity. The "Start Sprint" button sets the sprint's status to active.